`execution_identity` is a field on agents in Claude Managed Agents, added to the Anthropic CLI (`ant`) in version 1.41.0 on 2026-10-14. The release before it, version 1.40.0 of 2026-10-09, had added three other Managed Agents features: workflows, multiagent configuration and thread status filtering.